A greeting-card verse generator is headed for Claude Opus 4.8, and its request code has three old habits. It tunes randomness, it sets a fixed token allowance for reasoning, and it writes the opening of Claude's reply to force a format.

`/claude-api migrate`, from the `claude-api` Agent Skill bundled with Claude Code, handles each one when it moves code to a newer model:

- **Sampling parameters:** it removes `temperature`, `top_p` and `top_k` for Claude Opus 4.8 and Claude Opus 4.7, where this is a breaking parameter change.
- **Thinking configuration:** it converts the budgeted form to the adaptive form, as shown below.
- **Prefill:** it converts assistant-message prefill, the pre-written start of the reply, to structured outputs where applicable.

```text
thinking: {type: "enabled", budget_tokens: N}  →  thinking: {type: "adaptive"}
```